**Testing a device for Claude's virtual machine before installing**

An administrator who wants to know whether a computer can host Claude's virtual machine doesn't have to install Claude Desktop or sign in to find out. A small program that runs by itself answers the question ahead of time. It is called the readiness check, and it belongs at the start of a rollout of Claude Desktop on third-party (3P), the managed setup in which Claude Desktop uses third-party inference. The virtual machine it tests for is the one Claude Desktop uses for tasks.